Whether a row in a QuickBooks transaction register is income or expense can be read from its sign in most QuickBooks exports: positive means income and negative means expense, and that value sits in `Amount`. A label such as Invoice, Payment, Expense or Deposit is found in `TxnType`. The date of the transaction itself, as opposed to its posting date, is in `TxnDate`. The month-end-prep skill of Anthropic's small-business plugin gives these definitions in its QuickBooks reconciliation reference.